**Q: Coding use cases for Claude projects? Multi-repo changes in particular.**

Anthropic offers two coding examples for the redesigned Claude projects, announced in beta for Team and Enterprise plans on November 30, 2026. For multi-repository changes, you ask Claude to bring every service up to a new lint config, and it runs a thread for each repository, each with its own pull request. Threads are the separate pieces of work that Claude runs in parallel within a project. The second example is a migration: asked to move an app off a deprecated library, Claude splits the work into threads that follow the project's instructions, while new bugs go into the same conversation.